Splitting a job among subagents in the Claude Managed Agents beta brings two session mechanics with it: session threads and cross-posted tool confirmations. Getting there takes two changes to the agent configuration. One is a system-prompt line telling the agent when a workflow run should start. The other is the `multiagent` field, with `subagents` filled in and `workflows` enabled:

```
multiagent: {
  type: "multiagent_20261001",
  subagents: {...},
  workflows: {type: "enabled"}
}
```